**We're on Enterprise with an IP allowlist and tenant restrictions set up. So nobody can message Claude in Slack from outside our network, correct?**

Not correct. Your Claude organization's IP allowlist and tenant restrictions, available on the Enterprise plan, don't cover the messages people send Claude in Slack through Claude Tag. Those messages reach Anthropic from Slack's servers rather than from the sender's network.

Both controls still apply to your organization on claude.ai, for example when an Owner changes Claude Tag settings. To limit who can message Claude in Slack, an Owner turns on **Restrict to roles with Claude Tag access**, so that only members whose role grants the **Claude Tag in Slack** capability can use Claude.